A plugin submitted to Anthropic's directory can clear validation and the security scan and still not be live, because passing the checks and being published are separate steps. For the first version that passes, the developer has to act. The step happens in the developer portal at claude.ai/directory/manage: open the plugin's page and select **Publish**.